Two weeks ago, the developer of a home-brewing recipe scaler could type any address into the homepage field. Today, with the app submitted, the Claude Console rejects a freshly registered domain and offers no way to verify it.

The difference is the status of her Linked billing app, which belongs to the Claude Platform OAuth beta. In **Testing**, the Console looks for proven domains (those verified with a DNS TXT record) only at the moment of publishing. While the status is **In review**, the homepage and each redirect URI that isn't local must already be on domains that her organization has proven. If they aren't, the Console refuses the edit and doesn't display **Prove your domain**.

Her move to the new domain has to wait for the review to end. Local redirect URIs on `localhost`, `127.0.0.1`, or `[::1]` are outside this check.